# Design note: a connector report across child organizations

**Goal.** A company with a parent organization and several linked Claude Enterprise organizations wants a monthly report of newly added Connectors (remote MCP servers added for members). The report uses List Connectors in the beta Connectors API.

**Key choice.** The job uses an Admin API key with `read:org_audit` that was created for all of the parent's linked organizations. Such a key, or a `read:compliance_org_data` key created the same way, can pass `organization_id` (a UUID or `org_`-prefixed ID) to read a child organization. Other keys may name only their own organization and get 404 otherwise. A key without an organization of its own must always send the parameter.

**Failure handling.** A 400 results when the value is in neither format. A 404 results when the organization is not a child of the key's parent or does not have the Connectors API.

**Filters.** The four RFC 3339 bounds `created_at[gt]`, `created_at[gte]`, `created_at[lt]` and `created_at[lte]` can be combined into a window. Further narrowing is available through `installation_source` (`directory` or `custom`), `enabled` (boolean) and `directory_connector_ids[]` (up to 100 `mcpd_`-prefixed listing IDs).

```bash
curl -G https://api.anthropic.com/v1/organizations/connectors \
    --data-urlencode "organization_id=$CHILD_ORG_ID" \
    --data-urlencode 'created_at[gte]=2026-10-01T00:00:00Z' \
    --data-urlencode 'created_at[lt]=2026-11-01T00:00:00Z' \
    -H 'anthropic-version: 2026-10-21' \
    -H 'anthropic-beta: ce-connectors-2026-09-16' \
    -H "Authorization: Bearer $ANTHROPIC_API_KEY"
```

**Columns.** The server column shows `url`, which is the origin only (scheme://host[:port], without path or query) and is null when no publishable origin exists. Rows whose `created_by` is a `system_actor` are labeled by `service`, which a Connector always has: `default-connectors` for the defaults Anthropic adds, and `connector-migration` for former Gmail, Google Calendar and Google Drive integrations.